**`capabilities.thinking.types.between_tools` in the Models API**

The field `capabilities.thinking.types.between_tools` is part of the model information that the Claude API's Models API returns. Added on October 15, 2026, it reports whether a model accepts the `between_tools` thinking type, a request setting that turns off up-front thinking. Both Models API endpoints include it, the one that lists models and the one that retrieves a single model:

```
GET /v1/models
GET /v1/models/{model_id}
```

The setting that the field describes looks like this in a request:

```json
{"thinking": {"type": "between_tools"}}
```